**Q: If search technology keeps improving, user satisfaction must be climbing too, surely? I heard Genspark's CTO had a view on this.**

Kay Zhu, Genspark's co-founder and CTO, says it isn't climbing. In Anthropic's Genspark customer story, he noted that search satisfaction in the field has hovered around 80% for a decade, no matter how much better the underlying systems get. The explanation is that users adapt: as a system handles more, people bring it harder questions, so the satisfaction rate stays flat. Genspark, which launched in mid-2024 as an AI search product, was seeing the same pattern in its own use. Hard questions hit walls that its graph of predefined workflow nodes couldn't route around.